**Claude Platform on AWS, Microsoft Foundry, and Anthropic's processor role**

Claude Platform on AWS, Claude in Microsoft Foundry, and Claude Models on Google Cloud (Anthropic managed) have something in common with the Claude API at `api.anthropic.com`: on each of the four, Anthropic is the data processor. The "(Anthropic managed)" label matters, because on the Google managed variant of Claude Models on Google Cloud, and on Amazon Bedrock, the cloud provider fills that role.